**Decision guide: RAG or tool use for a Claude customer support chatbot**

Two techniques bring outside information to a support bot built on the Claude API, and they solve different problems.

**Choose Retrieval Augmented Generation (RAG) when the prompt has grown too large.** A bot that packs large amounts of static and dynamic context into each request can become expensive, answer more slowly and run into context window limits. RAG addresses this by passing the information through an embedding model, such as one from Voyage AI by MongoDB, which turns it into vector representations. When a question arrives, the application retrieves the material relevant to that query, so that not every prompt has to carry all possible context. For support systems with extensive context requirements, RAG has been shown to raise accuracy, shorten response times and lower API costs.

**Choose tool use when the answer depends on real-time data.** An account balance or a customer's policy details call for live information, and embedding-based RAG is not sufficient for such queries. With client-side tool use, Claude signals which tool to call and with which arguments, and the application runs it. Live data then flows into the reply, which makes the experience more personalized and efficient.

| Situation | Technique |
|---|---|
| Extensive context makes requests costly or slow | RAG |
| Prompt is reaching the context window limit | RAG |
| Customer asks for an account balance or policy details | Tool use |
| Bot must look up customer information or retrieve order details | Tool use |
| Customer wants an order cancelled | Tool use |

The last row shows that tools go beyond reading data, since the bot can cancel an order on the customer's behalf.